**Q: I assume I have to switch on the claim-checking in Claude Science myself each time?**

No. The background reviewer in Claude Science runs every session by default, although you can also trigger it manually at any point.

It is a separate agent from the one doing your analysis. While the primary agent works, the reviewer reads the session's transcript and flags any claim that it cannot trace to evidence. Its findings appear inline, at the suspect sentence, and the primary agent fixes them before finishing.